The `crm-autopilot` cleanup checklist, in Anthropic's small-business plugin, sets an output format for Claude's findings on a deal. They are presented as a numbered list. Each item shows what was flagged, the evidence (email subject and date, or meeting title and date), and the proposed action, or "flag only" for stage changes. Claude then asks for approval, either item by item or in bulk, and writes only what is approved.